**I'm looking over the claude-cookbooks review-issue command before borrowing ideas from it. Am I right that its tool list names specific `gh issue` subcommands rather than open shell access?**

Yes. The frontmatter of `.claude/commands/review-issue.md` in anthropics/claude-cookbooks, the block of settings at the top of the file, has an `allowed-tools` line. Its five Bash entries each name a GitHub CLI issue subcommand: view, list, comment, edit and close. The line also includes Read, Glob, Grep and AskUserQuestion. The full frontmatter is:

```
---
allowed-tools: Bash(gh issue view:*), Bash(gh issue list:*), Bash(gh issue comment:*), Bash(gh issue edit:*), Bash(gh issue close:*), Read, Glob, Grep, AskUserQuestion
description: Review and respond to a GitHub issue
---
```

The command uses AskUserQuestion to get the user's approval before posting, labeling or closing.